`sudo rm -r` with a full path deletes the credentials of a removed Docker Compose install of a Claude Enterprise MCP tunnel:

```bash
sudo rm -r /path/to/mcp-tunnel/data
```

The full path protects other directories named `data`. The deletion ensures a new install doesn't use the certificate authority (CA) again. Work on the departing install only, and if you moved the CA, first check that it is on the new first host. Delete any backup of these credentials when no install uses the CA.